**The `vault_id:` keyword in `credentials.update` (Claude Managed Agents, Ruby)**

`vault_id:` tells `client.beta.vaults.credentials.update` which vault holds the credential being rotated. In the Ruby SDK's beta Managed Agents API, the positional argument of `update` is the credential's ID. This differs from `client.beta.vaults.credentials.create`, where the vault ID takes the positional slot. A rotation, for instance after a token refresh, sends an `auth` hash with the `mcp_oauth` type, the new access token, its expiry and the new refresh token.

```ruby
client.beta.vaults.credentials.update(
  credential.id,
  vault_id: vault.id,
  auth: {
    type: "mcp_oauth",
    access_token: "xoxp-new-...",
    expires_at: "2026-05-15T00:00:00Z",
    refresh: {refresh_token: "xoxe-1-new-..."}
  }
)
```